Incomplete registration of a plugin version's skills with claude.ai leaves members unable to use them, and no field in the Claude Plugins API shows it. Besides `registration_pending`, an upload that failed in another way can cause it. Rule out the version's scan and the plugin's installation settings first. For an unpinned plugin, follow the `registration_pending` steps and upload the same files again. For a pinned plugin, upload the files as a new version and then set `served_version_id` to it; while pinned, an upload alone or setting the version already served registers nothing.